To prepare for a meeting or draft a document with Claude Cowork, an effective prompt points to specific material and defines the deliverable. In one illustrative example, a user with a 10am Acme Corp meeting asks for notes from the last two calls, open feedback items tagged 'Acme', and the past month of #acme-account Slack threads, delivered as a one-page brief. That improves on "Help me get ready for tomorrow." In another, "Draft a board update" becomes a request naming a template for structure, a metrics sheet, and past updates for tone. Anthropic offers both in its Claude Cowork Product Guide.